**Ranking a stuck update in the on-call queue**

The on-call engineer at a pet insurance comparison site has two alerts. One says the new pods of the company's Claude Enterprise MCP tunnel on Kubernetes never became Ready. Staff can still use their internal tools through Claude, so he is inclined to mark it low priority.

The stalled rollout deserves immediate attention. Ready means that a pod is connected to Anthropic, so the new pods aren't connected, and the old pods that remain serve only until they restart. Today's working calls depend on pods that won't survive a restart.

He lists the pods to see the old and new ones, using the default install name:

```bash
kubectl -n mcp-tunnel get pods -l app.kubernetes.io/component=gateway
```

Then he corrects what stalled the rollout. The change counts as complete only when no old pod remains and each new pod is Ready.